`GoogleCloud` and `Vertex` are the two markers in Anthropic SDK client names for Claude on Google Cloud. Every SDK client whose name has `GoogleCloud` in it, such as `AnthropicGoogleCloud`, works with Claude Models on Google Cloud (Anthropic managed). Every one with `Vertex` in it, such as `AnthropicVertex`, works with Claude Models on Google Cloud (Google managed). The Go SDK writes these markers entirely in lowercase:

```text
googlecloud.NewClient()    Go, Anthropic managed
vertex.WithGoogleAuth()    Go, Google managed
```